**Troubleshooting: a team's Claude Code results keep missing the mark**

*Symptom 1: developers hand off loose requests and the output isn't what they wanted.*

The likely cause is that onboarding never established goal clarity. Anthropic's AI Fluency Index identifies clarifying the goal, stating what you want before Claude starts working, as the signature move (the gateway behavior) for Claude Code and Claude Cowork. Teach it first. Users who clarify the goal also tend to specify format, set interaction style deliberately and break tasks down well.

*Symptom 2: the diff was reviewed and the test ran, yet the approach was wrong.*

Reviewing a diff, running a test or skimming output is genuine verification, but observation catches only the errors you can see. Wrong assumptions, missing context and plausible-but-false claims get past it, and a diff that compiles can still encode the wrong approach. Add the Basic-level check for Claude Code: before accepting the diff, ask Claude what it assumed.

*Symptom 3: experienced users question the output no more than newcomers do.*

This matches the research. Discernment, the set of behaviors for evaluating what Claude gives back, doesn't grow with tenure and doesn't transfer from knowing the features. It has to be taught on purpose, and it is the place to concentrate limited training time.

*Symptom 4: a reusable capability or repo setup is trusted without being examined.*

Use the checks for the two higher levels. At the Middle level, test a Skill, slash command or MCP capability on a case it might get wrong. At the Lasting level, audit the configuration (CLAUDE.md, hooks, subagents) and confirm that Claude is using it the way you expect.